`POST /v1/agents` is the curl form of the call that creates an agent in Claude Managed Agents (beta, header `managed-agents-2026-04-01`). An agent is the configuration that the server persists and versions. The same operation has these spellings elsewhere:

| Language or tool | Call |
| --- | --- |
| Python | `client.beta.agents.create(...)` |
| C# | `client.Beta.Agents.Create(...)` |
| Go | `client.Beta.Agents.New(...)` |
| Java, Rust | `client.beta().agents().create(...)` |
| PHP | `$client->beta->agents->create(...)` |
| CLI | `ant beta:agents create` |